Custom Claude artifacts that save entries can be filled from an existing spreadsheet. After Claude builds a new tracker, attach the spreadsheet in the conversation and ask Claude to bring its contents in, for example "Load these forty rows into the tracker." A custom artifact is an interactive page Claude creates from scratch for your request, and saving entries in one requires a paid plan.